Claude Tag handles one-to-one Slack DMs differently depending on whether the sender has connected a Claude account. For a member who hasn't connected one, the DM can bill to the organization, drawing from its usage balance, but only for a limited time. A member who has connected an account is billed on their own seat instead. Claude Tag is available on Team and Enterprise plans.